# Questions and Answers: Looking Into Sessions on the Claude Platform

The word "session" applies to both Claude Managed Agents runs and people's use of Claude products. Different tools expose each kind.

**How do I examine a Managed Agents session?**
Open the session viewer in the Claude Console, redesigned on August 19, 2026. The transcript is grouped by model request, and a timeline minimap accompanies it.

**Where does the Console show what a session cost?**
The Inspector panel shows session details and cost. It also lists raw events, statistics for each tool, mounted resources, and activity for each thread.

**Can a Managed Agents session in my own sandbox use a memory store?**
Yes. Since August 19, 2026, sessions in a self-hosted sandbox can attach memory stores. The SDK workers for Python, TypeScript, and Go download each store to its `mount_path` inside the sandbox, and the agent's changes are synced back to the store.

**How are Cowork and Claude Code transcripts retrieved?**
The Compliance API session endpoints return them. For those two products the endpoints have been out of beta since August 26, 2026.

**Do those endpoints include Excel or Word sessions?**
The local session endpoints, which cover sessions on users' machines, added Claude for Microsoft 365 transcripts on August 26, 2026, in beta for Claude Enterprise organizations. Excel, PowerPoint, Word, and Outlook are included, and their `product_surface` values start with `office_agents`.

**What about Claude Science?**
It joined the same beta on the same date, and its sessions carry the `product_surface` value `claude_science`.

**Is a separate key needed for the newer products?**
No. The existing Compliance Access Key works, using the `read:compliance_user_data` scope.